**Giving Claude feedback on a specific part of an app's interface**

To give Claude feedback on one particular piece of a running app's interface, a developer can pick that piece out visually. The developer selects the visual element while the app is displayed, and the feedback goes straight to Claude for another round of iteration. The place where this happens is the app preview in Claude Code on desktop, a view of the running app that Anthropic announced on February 20, 2026.